**Q: My Claude plugin marketplace report lists warnings but says `valid: true`. Bug? Also, another one shows `total_plugin_count: 0` although I declared five plugins.**

Neither is a bug. In a plugin marketplace validation report from the Claude Plugins API (Claude Enterprise organizations only), `valid` depends on two conditions: `marketplace.json` is well-formed, and a synchronization would skip no plugin. Warnings play no part and never turn `valid` to false.

`total_plugin_count` is the number of plugins that `marketplace.json` declares. It falls to 0 when the file could not be read, which is the likely story for your second report. Look at its `manifest_error` field for the reason.